**Q: We run on Claude Platform on AWS. A message read in the Safety Cases API is returning 403, and a colleague told me to check the `flagged_messages:read` scope. Is that the right fix for us?**

That advice belongs to Claude Platform, where a 403 is fixed by sending an access token for flagged messages with that scope. For Claude Platform on AWS, the fix for a 403 on a message read (a request to read a flagged message) is to go back to the steps for getting access to the Safety Cases API and check your setup against every one of them. Teams on Claude Models on Google Cloud (Anthropic managed) follow the same procedure when a message read returns 403.